**Resuming a conversation that paused during web search**

An application that gives Claude a server tool, web search being one example, should be ready for a response that comes back paused. The way forward is a follow-up request to the Claude Messages API that includes the paused response exactly as it was received. Code can recognize the situation by checking `stop_reason`: a paused response carries the value `pause_turn`.